A newsroom developer uses Claude to check figures in dense infographics. On hard questions his Python script sometimes prints an empty string. The response had content, but no answer text and no request for a tool.

That pattern fits a turn that hit the token cap mid-thought, reported as `stop_reason == "max_tokens"`. The Claude Cookbook's manual Messages API loop, after finding no tool calls, hands the partial turn back and asks for a short wrap-up:

```python
if (
    response.stop_reason == "max_tokens"
    and not any(block.type == "text" for block in response.content)
    and response.content
    and not nudged
):
    nudged = True
    messages.append({"role": "assistant", "content": response.content})
    messages.append(
        {
            "role": "user",
            "content": "You ran out of output tokens. State your final answer concisely now.",
        }
    )
    continue
```

The `nudged` flag starts as `False` before the loop, so the request goes out only once per run.